# How to List Managed Agents Sessions on Claude Platform on AWS

These steps call List Sessions (`GET /v1/sessions`), a beta endpoint of the Claude API, through Claude Platform on AWS with curl.

1. **Set the environment variables.** The command reads five of them: `AWS_REGION`, `AWS_ACCESS_KEY_ID`, `AWS_SECRET_ACCESS_KEY`, `AWS_SESSION_TOKEN` and `ANTHROPIC_AWS_WORKSPACE_ID`.

2. **Build the URL from your region.** The address is `https://aws-external-anthropic.$AWS_REGION.api.aws/v1/sessions`. The region sits inside the hostname, between `aws-external-anthropic` and `api.aws`.

3. **Write the SigV4 signing string.** SigV4 is the AWS signing method that authenticates the request. Pass `aws:amz:$AWS_REGION:aws-external-anthropic` to `--aws-sigv4`, where `aws-external-anthropic` is the service name. Give the access key ID and secret access key to `--user`, separated by a colon.

4. **Attach the session token.** Send the AWS session token in its own header, `x-amz-security-token: $AWS_SESSION_TOKEN`.

5. **Name the workspace.** Put the workspace ID in the header `anthropic-workspace-id: $ANTHROPIC_AWS_WORKSPACE_ID`.

6. **Run the complete command.**

```bash
curl https://aws-external-anthropic.$AWS_REGION.api.aws/v1/sessions \
    -H 'anthropic-version: 2026-10-21' \
    -H 'anthropic-beta: managed-agents-2026-04-01' \
    --aws-sigv4 "aws:amz:$AWS_REGION:aws-external-anthropic" \
    --user "$AWS_ACCESS_KEY_ID:$AWS_SECRET_ACCESS_KEY" \
    -H "x-amz-security-token: $AWS_SESSION_TOKEN" \
    -H "anthropic-workspace-id: $ANTHROPIC_AWS_WORKSPACE_ID"
```

`$AWS_REGION` appears twice in the command, once in the hostname and once in the signing string. List Sessions returns the sessions in a `data` array, newest first by default, and leaves out archived sessions unless `include_archived` is true.